**From an email address in a group to a person's name**

Displaying "Priya Sharma" instead of `priya@example.com` for someone in a group requires a second lookup in the Claude Compliance API. Full names are found through the organization users list, `GET /v1/compliance/organizations/{org_uuid}/users`, in its `full_name` field. The record to begin from identifies the person by `user_id` and `email` and has `created_at` and `updated_at` timestamps; it is the group member record that List Compliance Group Members returns.